**Claude Code as a model migration helper**

Claude Code can migrate a project's code to a newer Claude model. The request is a single line that starts with `/claude-api` and then states the target in plain words:

```text
/claude-api migrate this project to the latest Claude Opus model
```

The command is suggested for projects that call Claude Models on Google Cloud (Google managed), where models such as Claude Opus 4.5 (`claude-opus-4-5@20251101`) are deprecated.